A data-cleaning agent for a charity's donor spreadsheets can run for a while, and its developer rotates canned phrases such as "Crunching numbers…" so that staff know it is alive. The phrases have nothing to do with the actual work.

Two beta values of the thinking display setting put real status text into the `thinking_delta` events of a Messages API stream. `"titles"` streams short thinking titles that say what Claude is working on, at most one in each delta, so a new title can replace the previous one in a status line. `"updates"` streams only the progress updates that some models write between tool calls.

Both values are in beta. Since only some models write progress updates, an interface built on `"updates"` must cope with having nothing to show. Empty deltas can occur and should be skipped.